# Side by Side: Requiring Approval at Creation, in an Override, or Afterward

When a person has to approve a toolset's calls in Claude Managed Agents on Amazon Bedrock (beta), the permission policy is `{"type": "always_ask"}`. It belongs in two places: the toolset's default and each per-tool `configs` (C#, Go: `Configs`) entry that names a different policy. The default sits in this field (Java, PHP: `defaultConfig.permissionPolicy`; C#, Go: `DefaultConfig.PermissionPolicy`):

```json
"default_config": {"permission_policy": {"type": "always_ask"}}
```

How much work follows depends on where you start.

| Starting point | What to do |
| --- | --- |
| New agent | Set both places in the create request. |
| Session that overrides the agent's tools | Set both places in the override, since it replaces the agent's tools. |
| Existing agent | Follow the five steps below. |

For an existing agent:

1. Read it and update it with `always_ask`, resending everything in `tools` that should stay, because the update replaces `tools`.
2. Read it back and correct entries that show another policy, again sending all of `tools`.
3. Point any coordinator that lists the agent at the new version, sending its whole agent list with the other entries' `version` values.
4. Review how new sessions start. Those naming an older agent version or overriding tools aren't reached.
5. Archive existing sessions of the agent or its coordinators, and start new ones.

Whenever you send a toolset, what you send decides each entry's policy. An entry carrying no policy is saved with the toolset's policy from that same request. An entry you read and return keeps the policy it had. An entry you omit is dropped, and its tool falls back to the toolset's settings, including whether it's enabled.